`deploy-infrastructure.yml`, a GitHub Actions workflow in Anthropic's archived riv2025-long-horizon-coding-agent-demo repository, had a single hardcoded value according to the audit in LEARNINGS.md: the top-level `AWS_REGION: us-east-1`, rated must-fix. The recommended replacement reads the region from a repository variable:

```yaml
AWS_REGION: ${{ vars.AWS_REGION }}
```

The audit said that all other configuration in the file, such as bucket names and role ARNs, appeared to use `${{ vars.* }}` or `${{ secrets.* }}` correctly.